A user who wants to cut an app's lasting link to their Claude account can do it on claude.ai. That link is called a sign-in connection in Sign in with Claude (beta), and it lets the app obtain new ID tokens with no further sign-in. Developers who can't find the connection ID in the Claude Console can ask the user to end the link this way. The path is to open **Settings > Account** and unlink the app under the heading **External apps you signed in to with Claude**.